Dev pasted a TypeScript sample into his garden planner, an MCP App that renders in Claude, hoping that Claude could then add plants to the layout on screen. His project has no build step, and the sample starts with these lines:

```ts
import { App } from "@modelcontextprotocol/ext-apps";
import { z } from "zod";
```

A browser can't resolve packages imported by name like this. A script that registers app tools (tools that let Claude change what the open app shows) with `app.registerTool` and imports both packages by name has to be bundled.

Dev has two paths. He can bundle the script of his view, which is one rendered instance of the app's UI, and use `app.registerTool` with `@modelcontextprotocol/ext-apps` 1.7.0 or later. If his view loads the MCP Apps SDK from a CDN, he should register with the `onlisttools` and `oncalltool` handlers instead. App tools aren't available in every organization or conversation.